**How do I pull down the actual files for one version of a plugin in our Claude Enterprise org?**

Anthropic's Plugins API, which is open to Claude Enterprise organizations only, has an endpoint for this called Download Plugin Version Archive. Send a `GET` request to `/v1/organizations/plugins/{plugin_id}/versions/{version}/content`, filling in the Plugin's ID and the ID of the Plugin Version you want. The response is that one version's `.zip` archive, byte for byte as it is stored. Each call covers a single version, so fetching three versions of the same Plugin takes three requests, each with a different version ID in the path.